**Q: My Claude batch has ended. Does the Rust SDK hand me a `Vec` of answers that I can loop over with `for`?**

It gives you a stream. For the Message Batches API in the Claude API Rust SDK, `results` opens the stream, and you pull one line at a time with `try_next`:

```rust
let batches = client.messages().batches();
let mut results = batches.results(&batch.id).await?;
while let Some(line) = results.try_next().await? {
    println!("[{}] {}", line.custom_id, line.result.kind());
}
```

Each line has two fields to work with. `custom_id` is the label you gave the request when you created the batch, and `result` is a `MessageBatchResult` that describes how the request turned out. The loop finishes when the stream has no more lines.